Growing a Claude Tag Bundle's plugin list in small steps means resending what is already there. A plugins request replaces the list, so the first request carries the current plugins plus a few new ones, and the next carries that result plus a few more. This stepwise approach is the recommended recovery in the Claude Tag API (beta, for Claude Enterprise organizations only) after a single request that added many plugins failed with status `503`.